A key such as an Admin API key with only `read:connectors` gets a 404 if it tries to read a different organization's block on a directory connector through the Claude API. The exception is a `read:org_audit` or `read:compliance_org_data` key created for all of a parent organization's linked organizations. Every other key calling Get Connector Request Block can supply nothing but its own organization's ID as `organization_id`. This holds in the Connectors API, a beta limited to Claude Enterprise organizations and unavailable on Claude Platform (Claude Console) or with HIPAA readiness enabled.